**What does a full Claude Managed Agents webhook route look like in Python, from request to fetching the session? I use Flask.**

Run `pip install "anthropic[webhooks]"` to get `standardwebhooks`, and set `ANTHROPIC_WEBHOOK_SIGNING_KEY` to your endpoint's secret. The route hands the body as text plus the headers to the beta `unwrap()` helper, answers 400 if verification fails, branches on `event.data.type`, fetches the resource by its ID, and acknowledges with a `2xx`.

```python
from flask import Flask, request
import anthropic
import standardwebhooks

client = anthropic.Anthropic()
app = Flask(__name__)


@app.route("/webhook", methods=["POST"])
def webhook():
    try:
        event = client.beta.webhooks.unwrap(
            request.get_data(as_text=True),
            headers=dict(request.headers),
        )
    except standardwebhooks.WebhookVerificationError:
        return "invalid signature", 400

    if event.data.type == "session.status_idled":
        session = client.beta.sessions.retrieve(event.data.id)
        print("session idled:", session)

    return "", 204
```